An agent can act on advice that its client never gets to read. In Claude Managed Agents (beta), this happens when the consulted model's guidance is read by the agent on the server side while the client is handed only a placeholder:

```json
[{"type": "redacted"}]
```

The placeholder is expected behavior with the default advisor choice, Claude Opus 5.6 (`claude-opus-5-6`). An advisor model that delivers its advice this way is called a redacted advisor.